**Q: I assumed that in the Zoom Meeting SDK for Windows you switch to your own interface later on, after joining, by creating a UI manager. Is that what turns Custom UI mode on?**

No, the switch happens at initialization. Custom UI mode, where the app hosts meeting video in its own window, is enabled by an option on the `InitParam` structure that is set before `InitSDK` is called:

```cpp
InitParam initParam;

// CRITICAL: This is what makes it Custom UI mode
initParam.obConfigOpts.optionalFeatures = ENABLE_CUSTOMIZED_UI_FLAG;

SDKError err = InitSDK(initParam);
```

The Custom UI example in the Zoom plugin, part of Anthropic's knowledge-work-plugins repository, labels that assignment critical because it is the line that makes the app a Custom UI app. The Custom UI manager does get created later, while the meeting is connecting, but the flag has already been passed to `InitSDK(initParam)` by then.